Read-only, controlled access to Insider CDP and APIs is what the Insider One entry in the Claude marketplace says AI-powered clients receive. By that entry's account, those clients can put secure queries in natural language while existing models for authentication, permissions and governance remain fully respected. The entry attributes this capability to Insider MCP, the name it uses when describing the plugin.